Dalia's data-cleaning service shows a "busy, retrying" banner whenever the agent retries an API call. After an SDK upgrade, the banner still appeared for 429 responses but no longer for 529 responses.

Her handler read the `api_retry` system message of the Claude Agent SDK for TypeScript and tested only `error === 'rate_limit'`. Version 0.3.150 changed that message to report `error: 'overloaded'` for 529 responses and reserved `'rate_limit'` for 429.

Consumers that handled 529 through `'rate_limit'` have two ways to adapt. Dalia can match both values:

```ts
error === 'rate_limit' || error === 'overloaded'
```

Or she can detect the 529 case by status:

```ts
error_status === 529
```

The split also lets her show separate wording for rate limiting (429) and overload (529).